# Choosing How Information Reaches People in the On-Call Kit

Anthropic's On-Call Kit, which puts Claude in a team's Slack incident channel, offers several routes for news to reach people. The right one depends on urgency and on who is asking.

**Must someone act now?** The kit has two urgency tiers. A *page* wakes a human immediately, and a *morning log* line waits for the daily summary. `ONCALL.md` decides which tier applies. Tools such as the pager are reached through MCP, the connector protocol, and the Claude org Owner attaches those connections as `TAG-SETUP.md` describes.

**Does one person have a question?** Anyone can ask in the channel, for example "safe to merge?". The answer draws on the open incident records and the health signals in `ONCALL.md`.

**Does the team want standing status?** That is opt-in, through the `weather` skill. Its routine writes a report every cycle to one linkable page and posts to the channel only on event gates. Each comparison is made against the last post the channel actually received, never against a report nobody saw.

**Should something recur?** Create a *routine*, a standing task that Claude runs in the channel on a schedule or trigger. Pasting or saying the request there is enough, as in "watch #ci-alerts" or "post the handoff Monday 9am". Anyone in the channel can list or disable routines. A *canvas*, Slack's built-in channel document, lists them and can optionally hold the weather report.

**Is it Monday morning?** The `handoff` skill delivers a triage-ready account of what happened, what it means and what you should do.

**Is the audience a future investigation?** Each resolved incident is appended to `lessons.md`, and recurring patterns move into reference files by pull request.